**When does the end-user prompt appear?**

*I'm writing a runbook for colleagues who will set up Enterprise Frontier Safeguards on Claude Platform. At what point should I warn them to expect the question about end users?*

Flag two moments. The Claude Console might ask when someone creates a workspace with Enterprise Frontier Safeguards (EFS) on, and it might ask when someone turns on EFS for the workspace. Write "might" in the runbook, because the question isn't always asked.

Have them note whether it appeared. For an application with no approved user profile, a **No** answer with EFS selected creates or selects the whole-application profile, whereas no question means creating an `application` user profile and requesting EFS approval for it.